Testing a first guess against a metric is the opening move in a triage sequence that Anthropic's oncall-kit illustrates with an invented incident. A flat `runner.available` rules out runner capacity. Scoping follows, using `sum(ci.test.failures) by (pipeline)` to compare 6 hours of failure rate with yesterday. The responder then reviews releases and the last 2 hours of merges to ci/ paths, pulls one complete failure log from the log store and reads beyond the summary, states the root cause, and asks a colleague for the fix, a revert. Resolution comes once metrics return to baseline. The fictional test fixture showing these steps is INC-2009.